**My colleague remembers Claude Sonnet 3.5 launching on Anthropic's own API only, with the cloud providers coming later. Who's right?**

Your colleague has it wrong. On June 20, 2024, Claude Sonnet 3.5 became available across three platforms: the Claude API, Amazon Bedrock, and Vertex AI. Anthropic described it at the time as its most intelligent model yet, a label that applied as of that date. A later event may be causing the confusion. On October 22, 2024, Claude Sonnet 3.5 got an upgrade, and Anthropic announced that upgraded model as available on the Claude API. The original June 20 launch named all three platforms.